**Q: Do the savings from giving a Claude agent a running clock hold across task types, or mainly on research work?**

They varied a lot. Anthropic measured two changes together: telling the agent that time matters and showing elapsed time on every request.

DRACO research tasks gained the most. A single Claude Opus 5.5 agent at `medium` effort took 47% less time and cost 60% less on the median task, with an average score 4.1 points lower. Elsewhere the time savings were smaller. The typical task took 14% less time on HLE and 7% less on an internal physics set, where the score dropped 3.0 points.

With a spread that wide, test the score on your own tasks first.